There's no need to append anything by hand after stepping a Ruby tool loop once. The beta tool runner in the Claude Ruby SDK adds the assistant message and the tool result to `runner.params[:messages]` before handing control back. With a `GetWeather` tool of your own and Claude Opus 5.6, the single step is `runner.next_message`, and the remaining turns run with `runner.run_until_finished`.

```ruby
runner = client.beta.messages.tool_runner(
  model: Anthropic::Model::CLAUDE_OPUS_5_6,
  max_tokens: 1024,
  max_iterations: 10,
  tools: [GetWeather.new],
  messages: [{role: "user", content: "What's the weather in San Francisco?"}]
)

runner.next_message        # one turn; history already updated
runner.run_until_finished  # finish the loop
```